# How to try a locally running MCP App in Claude

Claude on the web (claude.ai) and Claude Desktop both support MCP Apps, the interactive UIs that Model Context Protocol servers provide. A server on your own machine has to be exposed to the internet before you can test it with them, and a tunneling tool such as `cloudflared` does that job. These steps assume a project whose `build` script runs `vite build` and whose `serve` script runs `npx tsx server.ts`.

**1. Build the UI and start the server.** On macOS or Linux:

```bash
npm run build && npm run serve
```

Windows PowerShell uses a semicolon:

```powershell
npm run build; npm run serve
```

With the default configuration, the server answers at `http://localhost:3001/mcp`.

**2. Open a tunnel.** Use a separate terminal, and leave the server running in the first:

```bash
npx cloudflared tunnel --url http://localhost:3001
```

**3. Form the public address.** Copy the URL that the tunnel generates and add `/mcp` to the end. The result looks like `https://random-name.trycloudflare.com/mcp`.

**4. Register it in Claude.** The address is added as a custom connector. Click your profile, open **Settings**, choose **Connectors**, and then select **Add custom connector**. Supply the URL from step 3, including the `/mcp` suffix.

**Plan limit.** Every Claude plan includes custom connectors, so a paid subscription is not a prerequisite for this test. The Free plan is limited to one custom connector.